**We're retiring an internal MCP server and need to know which Agent Skills rely on it. Where should that information have been recorded?**

It belongs in the Dependencies field of your internal Skills registry, the catalog your organization maintains for each Agent Skill. That field lists the MCP servers, packages or external services a Skill requires, so searching it for your server shows the affected Skills. The Evaluation status field is useful here too. It gives the date and results of each Skill's last evaluation, which tells you when an affected Skill was last tested and how it did. The other three registry fields are Purpose, Owner and Version.